The `financial-statements` skill in the finance plugin of Anthropic's knowledge-work-plugins repository names six reclassifications, and the first three are these. Current/non-current reclassification moves long-term debt maturing within 12 months to current. Contra account netting nets allowances against gross receivables and accumulated depreciation against gross assets. Intercompany elimination removes intercompany balances and transactions in consolidation.